**Q: What's the web address for the Claude Science desktop app? My colleague had it in a browser tab, so I assumed it was a website.**

It has no public URL. The Claude Science desktop app, which has closed now that Claude Science is in Claude, is a local application that you open from the computer it's installed on. How it appears depends on the platform:

- **Windows:** you open it from the Start menu, and it runs in its own window.
- **Linux:** you start it with the `claude-science` command, and it opens in a browser tab.
- **macOS:** you open it from Applications or the Dock. It appears in a browser tab, or in its own window once an update has switched it over.

When it runs on a remote Linux server, the sign-in link reaches your browser through an SSH tunnel.